# Worked example: a repository link and five-hour usage in a Node.js status line for Claude Code

A developer on claude.ai Pro wants the Claude Code status line, the script-driven bar at the bottom of the interface, to show a clickable repository name and the usage of the rolling `five_hour` rate limit window.

```javascript
#!/usr/bin/env node
const { execSync } = require('child_process');
const path = require('path');

let input = '';
process.stdin.on('data', chunk => input += chunk);
process.stdin.on('end', () => {
    const data = JSON.parse(input);
    let line = `[${data.model.display_name}]`;

    try {
        let remote = execSync('git remote get-url origin', { encoding: 'utf8', stdio: ['pipe', 'pipe', 'ignore'] }).trim();
        remote = remote.replace(/^git@github\.com:/, 'https://github.com/').replace(/\.git$/, '');
        const repoName = path.basename(remote);
        line += ` 🔗 \x1b]8;;${remote}\x07${repoName}\x1b]8;;\x07`;
    } catch {}

    const fiveH = data.rate_limits?.five_hour?.used_percentage;
    if (fiveH != null) line += ` | 5h: ${Math.round(fiveH)}%`;

    console.log(line);
});
```

Suppose the remote is `git@github.com:acme/widgets.git`. It becomes `https://github.com/acme/widgets`, and `widgets` is wrapped in OSC 8 escape codes, which turn text into a link. Cmd-click opens it in the browser on macOS, and Ctrl-click does so on Windows or Linux.

Before the first API response, `rate_limits` is absent. Optional chaining yields `undefined`, the `!= null` check fails, and the segment is skipped. Later, a `used_percentage` of 41.2 on its 0 to 100 scale prints as `5h: 41%`. The window also carries `resets_at`, its reset time in Unix epoch seconds, which this script leaves unused.

A Python version would build the link as `f"\033]8;;{remote}\a{repo_name}\033]8;;\a"`. It would read usage through `rate = data.get('rate_limits', {})` and `rate.get('five_hour', {}).get('used_percentage')`, guarded by `is not None`.